For a Zoom meeting that starts immediately, the example in the rest-api skill of the Zoom plugin for Claude sends neither a `start_time` nor a `duration`. Its body names the topic "Quick Team Sync" and sets three options, `join_before_host` to `false`, `waiting_room` to `true` and `approval_type` to `2`. What marks it as an instant meeting is the type value `1`.

```bash
curl -X POST "https://api.zoom.us/v2/users/me/meetings" \
  -H "Authorization: Bearer ACCESS_TOKEN" \
  -H "Content-Type: application/json" \
  -d '{"topic": "Quick Team Sync", "type": 1, "settings": {"join_before_host": false, "waiting_room": true, "approval_type": 2}}'
```